Money is tight in the first year of Andre's food truck, and he has already cancelled two software subscriptions. He wants to learn how AI might help with the business side, but he keeps postponing it because he expects that hands-on practice will mean another monthly bill.

He can take part without one. The activities in the Claude Academy course "AI Fluency for small businesses" can be completed with no paid subscription. The course does require access to a language model for practice, and Andre can get that by visiting claude.ai and creating a free account for Claude, Anthropic's AI assistant. The first lesson's exercise for getting access takes 5–10 minutes. If he would rather practice with a different AI chatbot, the course allows that as well.